# Troubleshooting a Claude Code watch: skipped comments and unexpected stops

These entries cover watches, the ongoing work that Claude does on a pull request after `/ship` reviews it or after you type `/steward` in Claude Code.

**A review bot comments and Claude doesn't act.** By default, Claude works on your comments and those of some reviewers. If you trust the bot, add it by typing `/steward +` with its name:

```text
/steward +my-lint-bot
```

**A colleague's comments are skipped on bitbucket.org or Azure DevOps.** In a private repository on either host, Claude can pass over a reviewer's comments until you allow them. For a person you trust, add them as a reviewer and wait until they comment. Then type `/steward` and answer yes to `Let Claude act on this reviewer's comments`. The answer can be changed later under `codeHostReviewers` in `~/.claude.json`.

**The watch ended after a push.** A change to git's settings ends a watch, and both `git push -u` and `git branch -u` make such a change. Name the remote and the branch when you push during a watch:

```bash
git push origin <branch>
```

**A local commit appeared on the pull request.** Commits that you haven't pushed can travel with Claude's next push.

**The watch ended after an edit to the instructions file.** The file `.claude/skills/steward/SKILL.md`, in the repository's top folder, tells Claude which checks matter and how to run the tests. Adding or editing it yourself during a watch ends that watch.

**Claude passed over a line in that file.** It can skip a line that installs or downloads something.

To start a watch again, type `/steward` along with any base branch or bot that you named before.